**Do I have to wrap my Anthropic SDK calls in something to get OpenTelemetry traces?**

No wrapping is needed. The Anthropic SDK emits its spans through a *tracer provider*, which is the OpenTelemetry object responsible for creating spans and handing them to your exporter. Your application registers that provider, and the SDK uses whichever one you registered. The code that calls Claude, such as `client.messages.create(...)` in Python, is written exactly as it was before tracing. In Python the registration line is:

```python
trace.set_tracer_provider(provider)
```

Here `trace` is imported from `opentelemetry`, and `provider` is the `TracerProvider` that you configured with an exporter.